**Is `inline-tools-2026-09-15` a replacement for my MCP header? I want to attach a server mid-chat.**

It's an addition. To bring an MCP server into a Claude Messages API conversation that's already underway, send `inline-tools-2026-09-15` together with an MCP connector header that supports pinned tool lists, meaning `mcp-client-2026-09-15` or `mcp-client-2026-11-21`. The older `mcp-client-2025-11-20` lacks pinning. In the Python SDK's `client.beta.messages.create`, the pair looks like this:

```python
betas=["mcp-client-2026-11-21", "inline-tools-2026-09-15"]
```

For raw HTTP, comma-separate the two names in `anthropic-beta`. Both features are in beta. Use a single `mcp-client` header that your platform accepts, because `mcp-client-2026-11-21` combined with another `mcp-client` header returns a 400 error.